# Release ordering and the `post-session` hook

A Claude Code self-hosted environment (public beta, Team and Enterprise plans) executes cloud sessions on runners you operate. A runner sometimes *releases* a session, after which the session can resume on a different runner. The `post-session` hook, the script that runs once the Claude Code child has exited and before the workspace is torn down, may still be working at that moment. Whether a resume can overtake the hook depends, on runners at v2.1.236 or later, on what the session was doing.

## Hook first, release second

For a session that is idle after a turn, or one that timed out at startup, the runner stops the child, lets the hook run to completion, and only afterward releases the session. A message the user sends in the meantime can't resume the session elsewhere until the hook is done. A session whose turn has ended and that has only background tasks left counts as idle.

## Release first, hook second

For a session waiting on the user to answer a prompt, such as a permission prompt, the order flips. The runner releases the session and then starts the hook. A user message can therefore resume the session on another runner while the hook on the first runner is still running.

Runners before v2.1.236 used this second order in both situations.

## Events that trigger a release

The two orderings govern every release:

- the idle timeout
- the `--retire-at` time
- a session's `--kill-session-after-min` limit, on a runner at v2.1.260 or later

A `SIGTERM` drain is handled differently: the runner keeps the session lease until the hook has finished.